**Q: I hit a Claude Code error I can't find explained anywhere, and for another one the recommended fix did nothing. How do I tell whether it's an outage or a known bug?**

Two places cover that. For an outage, check status.claude.com, which lists active incidents. For a known bug, search the existing issues on GitHub at https://github.com/anthropics/claude-code/issues.

You can also examine your own setup. Running `claude doctor` from the shell produces a read-only diagnostic of the installation, and the `/doctor` checkup inside Claude Code finds and fixes setup problems. To report the error, run `/feedback`. It sends the transcript and a description to Anthropic when you are authenticated, and saves a local archive on third-party providers or without Anthropic credentials.